Felix built a server for a chain of bike shops. He would like it to ask "which store are you in?" as soon as a client connects or asks what tools exist.

Neither moment is allowed under the Model Context Protocol (MCP) proposal SEP-2322, "Multi Round-Trip Requests" (created 2026-02-03, Final). An `InputRequiredResult`, the reply that asks the client for more input, was forbidden at the time of writing on `PingRequest`, `InitializeRequest`, `CompleteRequest`, `SetLevelRequest`, `ListPromptsRequest`, `ListResourcesRequest`, `ListResourceTemplatesRequest`, `SubscribeRequest`, `UnsubscribeRequest`, `ListToolsRequest`, `GetTaskRequest`, `ListTasksRequest`, `CancelTaskRequest` and `TaskInputResponseRequest`.

Connecting is `InitializeRequest` and listing tools is `ListToolsRequest`, so both are out. Felix can move the question into his reply to `CallToolRequest`, one of four permitted requests alongside `GetPromptRequest`, `ReadResourceRequest` and `GetTaskPayloadRequest`. Because the SEP is a historical record, he should check the current MCP specification too.